**Our company logs in with Okta. I assumed in-app AWS sign-in for Claude Desktop on 3P only works with users kept in the AWS directory. Is that right?**

No, Okta works. During in-app AWS sign-in, where users of Claude Desktop on 3P with Amazon Bedrock authenticate through IAM Identity Center from the app, Identity Center redirects each user to whichever identity provider your organization has configured. That can be Entra ID, Okta, Google Workspace, or the Identity Center built-in directory. If your Identity Center is set up with Okta, your users click the button on the **Sign in with AWS** page, the AWS access portal opens in the system browser, and Identity Center sends them on to Okta.